"I'll just click through the setup now and tidy up the agent list after lunch," says an engineer at a car-sharing service. The company runs self-hosted Claude Managed Agents, and one of its agents is a load-testing bot that produced thousands of meaningless sessions this week.

That order would cost money. When enabling risk detection, the feature that reviews agent sessions for risks, the **Turn on for all agents** button starts the first check immediately. The check sends the content of recent sessions to the company's inference provider, and the company is billed for the calls.

The safe sequence in the server's console is to select **Risk detection**, click **Turn on risk detection**, uncheck the load-testing bot, and only then click **Turn on for all agents**. The selection can still be edited later through **More actions** (⋯) and **Select agents**, but by then the first check has already begun.